**I've used `block_binding` in plain Messages calls for a while. For Anthropic's Message Batches API, I assume it goes at the top level of the batch so it covers everything?**

No, it goes inside the individual item, at `params.thinking`. The `block_binding` object holds `prefix_mismatch_behavior`, which decides what happens to a thinking block whose preceding content changed after Claude produced it. It's relevant on models with preserved thinking, such as `claude-opus-5-6`. The relevant part of one item looks like this:

```json
{
  "params": {
    "thinking": {
      "type": "adaptive",
      "block_binding": {
        "prefix_mismatch_behavior": "drop_block"
      }
    }
  }
}
```

Repeat it in each item that needs it. `"drop_block"` discards the invalid blocks, while `"error"` makes the item resolve as `errored`. The setting's beta header is `anthropic-beta: thinking-binding-controls-2026-08-01`.